**Decision Guide: Matching a ClickUp Request to a Tool in the Claude Plugin**

Users of the ClickUp plugin, which is listed in the Claude marketplace on claude.com, give commands in natural language. According to the listing, those commands can search, create and retrieve tasks and documents, add comments and track time. This guide covers requests about tasks, documents, spaces and lists, and it pairs each one with the tool (a named operation of the plugin) whose name fits it.

**Is the request about a task?**
- To look for tasks, the matching tool is searchTasks.
- To retrieve one task by its ID, it is getTaskById.
- A new task corresponds to createTask.
- A change to an existing task corresponds to updateTask.
- Leaving a comment corresponds to addComment.

**Is the request about a document?**
- Reading a document matches readDocument.
- Changing a page of a document matches updateDocumentPage.
- Making a new document or a new page matches createDocumentOrPage, a single tool whose name covers both cases.

**Is the request about a ClickUp space or list?**
- A search for spaces fits searchSpaces.
- Retrieving information about a list fits getListInfo.
- Changing a list's information fits updateListInfo.

As an example, consider a user who wants to find a task about a product launch, comment on it and then read the launch plan document. Going by tool names, those three steps line up with searchTasks, addComment and readDocument. If the same user also wanted to start a new page for meeting notes, createDocumentOrPage would be the tool with the matching name.